**`ApiErrorKind::RateLimit` in a Rust match**

`ApiErrorKind::RateLimit` identifies HTTP status 429 in the Claude API Rust SDK. It's compared with `error.kind()` in a guard on `CallError::Api(error)`. Replacing the guard with `error.is_client_error()` widens the arm to every 4xx, and removing the guard widens it to every error response. The first matching arm runs, so these three go from narrow to wide.

```rust
match err {
    CallError::Api(error) if error.kind() == ApiErrorKind::RateLimit => { /* 429 */ }
    CallError::Api(error) if error.is_client_error() => { /* other 4xx */ }
    CallError::Api(error) => { /* remaining error responses */ }
    _ => {}
}
```